**`Profile version` in the Claude for Manufacturing plant profile**

`Profile version` is a field in the `## Plant context` block, the Markdown profile of a plant's setup that every skill in the Claude for Manufacturing plugin reads at run time by heading match. The onboarding skill's contract file, `config-profile.md`, says the number increments when the profile's schema changes, and not when a value changes. Editing the export folder or the report depth therefore leaves it where it was. The contract's example block begins like this:

```markdown
## Plant context

- **Profile version:** 2
- **Configured:** 2026-09-08
```